Five portal turns and three storefront turns make up the scripted conversations for the ACME Mobile demo in anthropics/commerce-agents. The storefront sequence compares plans, checks upgrade eligibility and switches plans. In the portal sequence, asking the agent to apply the staged change at turn three has no effect until that change is approved on its card, and turns four and five come after the approval. The script that runs them is `scripts/smoke_chat.py`, which selects the portal sequence when called this way and the storefront one when `--merchant` is left off:

```bash
scripts/smoke_chat.py --vertical telecom --merchant
```